**Q: Hi! Odd one. I ran a plan that reads our groups with Anthropic's Terraform provider, and one group came back with `role_ids` set to `null`. Did somebody strip all its roles, or is something else going on?**

A `null` there doesn't tell you the group has no roles. In the Anthropic Terraform provider's `anthropic_beta_rbac_groups` data source, `role_ids` normally lists the IDs of the RBAC (role-based access control) Roles attached to a group. When the value is `null`, role data was temporarily unavailable. Retry the read to distinguish that case from an empty list, which is a different result. Until a retry returns an actual list, you don't know which roles the group has. The provider is in public beta.